Which backdrop theme a Claude Code session gets depends on where in a git repository it starts, under Anthropic's Theme examples plugin. Starting inside a submodule gives the session a theme belonging to its own folder. Working in a linked worktree means sharing the project's theme, so applying or clearing one there changes it for the project. One case differs: if the project sits below the repository's top and the session begins at the worktree's top, the theme used and saved is that of the repository's top folder.